Two coworkers in a records office want old chats in Claude Desktop connected to Claude for Government. One joined last week and never used the browser version. The other used it for months under an earlier work email address and signs in to Claude Desktop with a newer one.

The import from Claude for Government Web, the web app, has two account conditions. You must have had an account on the web app, and that account's work email address must match the one on your account in Claude Desktop. The new hire does not meet the first condition, and the colleague with two different addresses does not meet the second.

During the import, Claude Desktop displays an email address after you sign in to Claude for Government Web. Check that it is your work address before clicking **Fetch export**.